**Q: My plan for our Windows app on the Zoom Video SDK is to subscribe to each participant's video as soon as the join callback fires. That's the natural spot, isn't it?**

No, and the Zoom plugin for Claude, in Anthropic's knowledge-work-plugins repository, singles this out. Its Windows video-rendering example labels one point a critical rule: "Subscribe in onUserVideoStatusChanged, NOT onUserJoin". The reason is that a remote user's video may not be ready yet when that user joins.

The example waits for `onUserVideoStatusChanged` and subscribes only after confirming that the user's video is on:

```cpp
ZoomVideoSDKVideoStatus status = user->GetVideoPipe()->getVideoStatus();
if (status.isOn) {
    // NOW it's safe to subscribe
    SubscribeToUser(user);
}
```

`SubscribeToUser` is the example's own method for subscribing to a remote user's video.